**No login to fall back on**

Nadia inherits a build workstation from a contractor who has left. She has never signed in to Claude Code on it, and her first prompt returns:

```text
Your ANTHROPIC_API_KEY belongs to a disabled organization · Update or unset the environment variable
```

The API rejected the key because its organization is disabled. The `Update or unset` wording adds that Claude Code found no claude.ai login to fall back to, so removing the key is only half of a fix.

Nadia has two options. She can unset the key in her shell, with `unset ANTHROPIC_API_KEY` on macOS or Linux or `Remove-Item Env:ANTHROPIC_API_KEY` in Windows PowerShell, and then run `/login` in a session. Alternatively, she can replace the key with one from an active Console organization. If she runs Claude Code in bare mode, the fix is to replace the key.